**The Claude Code transcript and skipped mod hooks**

The transcript in Claude Code reports when one of a mod's hooks is skipped by a plugin that runs first. The notice names two things: the event whose hook was skipped and the plugin that skipped it. A mod's hooks respond to events such as `tool.check` and `settings.read`, so the notice tells the mod's author which event was affected and which plugin was responsible.